To get more proactive behavior from an AI agent on a team, the people on that team tell it what they are working toward. Once it knows the goal, the agent is able to bring forward useful work in that direction. Claude Academy's "Building Effective Human-Agent Teams" course calls this goal the north star, and choosing it is always the humans' job.